A senior developer who has cleaned up many aging web services is asked to estimate work on an airline's decades-old reservation programs. He assumes it will resemble his earlier jobs and wants to know if that assumption holds.

According to Anthropic's article on COBOL modernization, it does not. Typical legacy refactoring updates familiar code to use better patterns. Work on COBOL means reverse engineering business logic from very old systems, untangling dependencies that evolved over decades, and translating institutional knowledge that now exists only in the code itself. The article says that modernizing such a system once required armies of consultants who spent years mapping workflows, which produced long timelines and high costs that few were willing to take on. Anthropic's position is that AI changes this by automating exploration and analysis.